**I tried passing the model name as a quoted string in Rust, like I would in a JSON body. Is that how it's done, and what do I import?**

The basic example for the Anthropic Rust SDK (in beta) passes the model as a typed value, `Model::ClaudeOpus5_6`. `Model` lives in `anthropic::types::messages` next to `MessageCreateParams`, which describes the request, and `MessageParam`, which describes one turn. `Client` comes from the crate root. One `use` statement covers a basic Claude API request:

```rust
use anthropic::{
    Client,
    types::messages::{MessageCreateParams, MessageParam, Model},
};
```

With those four names in scope, the request looks like this:

```rust
let client = Client::from_env()?;
let params = MessageCreateParams::builder()
    .model(Model::ClaudeOpus5_6)
    .max_tokens(1024)
    .messages([MessageParam::user("Suggest a name for my cat.")])
    .build();
```